Lena has been searching the Claude Agent SDK for separate functions to reopen an old conversation or branch one off, and she can't find any. She is porting a Python prototype to TypeScript and wants to know where these controls live in each language.

They are not standalone calls. Continue, resume and fork are option fields that she sets on `query()`. Python carries them in `ClaudeAgentOptions`, and TypeScript carries them in `Options`. Continue adds to the most recent session, resume adds to a session chosen by ID, and fork starts a new session from a copy of another's history. Names can differ between languages: Python's continue field is `continue_conversation=True`, while TypeScript's is `continue: true`, as here:

```typescript
query({
  prompt: "Now refactor it to use JWT",
  options: { continue: true }
})
```